A chess-training site shows a spinner while its coach writes out an analysis, and the developer fakes a typing effect afterwards by revealing the finished text letter by letter. Claude Managed Agents (beta) has live previews for this, but they are opt-in. The session's event stream, StreamEvents, delivers events via SSE (server-sent events), and an optional `event_deltas[]` parameter adds live-preview `event_start` and `event_delta` events to it:

```
GET /v1/sessions/{session_id}/events/stream?event_deltas[]=agent.message
anthropic-beta: managed-agents-2026-04-01
```

The value `agent.message` opts in to previews of the agent's messages, which is what the coach's analysis panel needs. The other value is `event_deltas[]=agent.thinking`, for previews of the agent's thinking. A client that leaves the parameter out does not get the preview events, so the site adds it and handles `event_start` and `event_delta` in place of its fake animation.